**Counting plugins that contribute hooks when names show as `"third-party"`**

In Claude Code telemetry, a hook from a plugin that is neither in the official marketplace nor in the built-in bundle reports `"third-party"` in `plugin.name`; the real name appears once `OTEL_LOG_TOOL_DETAILS=1` is set. Such plugins can still be counted without their names. A deterministic hash of plugin name and marketplace, delivered only to your configured exporter, distinguishes one from another. That hash is `plugin_id_hash`. Both attributes are present on the `claude_code.hook_registered` OpenTelemetry event only where `hook_source` equals `"pluginHook"`.